**Why can't I find memory stores in the Console deployment form?**

*I'm setting up a scheduled deployment for Claude Managed Agents in the Console, picked my self-hosted environment, and there's no memory store option. Guess they're unsupported for self-hosted?*

They are supported, and the gap is in the form. The Console deployment form doesn't offer memory stores for self-hosted environments, but such a deployment can still attach `memory_store` resources. Attach them through the API or an SDK. With the SDK, deployment calls live under `client.beta.deployments.*`, which sets the required `managed-agents-2026-04-01` beta header for you. One condition applies regardless of how you attach them: memory stores on a self-hosted environment require an SDK worker.